**Q: Augment Code runs Claude through Amazon Bedrock, doesn't it?**

No. According to Anthropic's guide "Building effective AI agents," Augment Code uses Claude on Google Cloud's Vertex AI. Amazon Bedrock does appear in the same chapter, but as the platform Thomson Reuters uses for CoCounsel. Augment Code applies Claude to helping developers find their way through complex codebases containing millions of interdependent lines of code. The guide says the platform lets teams understand sophisticated software systems faster, which in turn makes them more efficient at writing, documenting and maintaining code.